The maintainer of an MCP server for a payments system has three customers with conflicting demands. One runs its client behind NAT and can't accept incoming calls, another refuses to pay for constant checking, and the maintainer's own hosting is serverless and can't keep a connection open for every subscriber.

MCP Events, the Model Context Protocol's Beta extension for subscribing to upstream events, defines three delivery modes for this reason: poll, push and webhook. A serverless server can't hold a connection per subscriber, a client behind NAT can't receive a callback, and a cost-sensitive client shouldn't poll. No mode is mandatory. For each event type the server lists any non-empty subset in `delivery`, and the client SDK picks one it can use. The maintainer can list poll and webhook for the payment event type and omit push, which serves both customers without long-lived connections.